**Logging code execution calls live from a stream**

A live log of what Claude runs in the code execution sandbox needs the tool name first and the input next. With `"stream": true` on the Claude API, the name (for example `bash_code_execution`) and the call ID arrive in a `content_block_start` event whose block type is `server_tool_use`. The input follows as partial JSON in `content_block_delta` events, and the client reads it from the `partial_json` field of each `input_json_delta`.

```sse
event: content_block_delta
data: {"type": "content_block_delta", "index": 1, "delta": {"type": "input_json_delta", "partial_json": "{\"command\": \"python analyze.py\"}"}}
```